When a video segment happens in the same room the avatar photo already shows, describing that room again in the prompt is unnecessary; Claude should omit scene tokens such as wall color or daylight and rely on the reference. The opening words matter too, since a `nano-banana-2` edit meant for UGC (user-generated content) defaults to `Edit @Image1: ...` instead of `Compose ...`. Both instructions appear in the how-to-apply steps of `avatar-edit-not-regenerate.md`, a reference file of the QuickDesign skill.